**I already mounted a projected service account token in my k3s pod. Is the mount enough for the Anthropic SDK to find it, or is more wiring needed?**

More wiring is needed. Workload Identity Federation (WIF), which exchanges the pod's token for a Claude API access token, is configured through environment variables in the pod spec. On a self-managed cluster, set `ANTHROPIC_IDENTITY_TOKEN_FILE` to the projected token's path and add four IDs:

```yaml
env:
  - name: ANTHROPIC_IDENTITY_TOKEN_FILE
    value: /var/run/secrets/anthropic.com/token
  - name: ANTHROPIC_FEDERATION_RULE_ID
    value: fdrl_...
  - name: ANTHROPIC_ORGANIZATION_ID
    value: 00000000-0000-0000-0000-000000000000
  - name: ANTHROPIC_SERVICE_ACCOUNT_ID
    value: svac_...
  - name: ANTHROPIC_WORKSPACE_ID
    value: wrkspc_...
```

The file path above assumes a volume mounted at `/var/run/secrets/anthropic.com` with `path: token`. Replace the placeholder IDs with your own values. `ANTHROPIC_WORKSPACE_ID` is required when the federation rule covers multiple workspaces.